**We have a handful of service accounts spread over several workspaces, and I've lost track of which one is an admin where. Is there a way to check one account's role in one workspace?**

Yes. Call the Claude API's Get Service Account Workspace Member endpoint, in the beta organization API, with the workspace ID and the service account ID:

```
GET /v1/organizations/workspaces/{workspace_id}/service_accounts/{service_account_id}
```

It returns the membership record, and the field you want is `workspace_role`, the role that the service account holds in that workspace. A value looks like this:

```json
"workspace_role": "workspace_admin"
```

You need an OAuth access token with the `org:admin` scope, not an Admin API key. The lookup fails with 400 for an archived workspace and with 404 for an archived service account.